Getting on-brand slides or marketing assets from Claude through a design plugin takes some setup before the first request. The service is connected, the user's brand is added to it, and after that the user asks Claude for the designs they want. This connect, add brand, create order is the one given for Moda - Slides and Designs, a plugin in the Claude marketplace.